**Accepted values for `browserExternalPageTools`**

`browserExternalPageTools` is a string managed setting that keeps Claude's tools off external pages in the Claude desktop app's Browser pane. In `managed-settings.json`:

```json
{
  "browserExternalPageTools": "disabled"
}
```

The desktop app also accepts `"disable"`, in either case. The key is unset by default, so Claude's tools work on external pages. Any other value leaves the tools on, and a non-empty string that isn't one of the two accepted values logs a warning. The Claude Code terminal CLI ignores the key.